**How does RileyBot know who it's talking to? And does it simply hand students the answers?**

RileyBot, a K-12 learning assistant powered by Claude, integrates with school management systems. Through that integration it understands each student's age, classes, teachers and learning needs. Anthropic's case study says this context allows Claude, within RileyBot, to provide age-appropriate responses and to accommodate a student's learning needs.

As for handing over answers, the product is described as doing something else. It offers helpful instructions that guide students to the answer, rather than just giving the answer to them.